To support both AWS and Google Cloud, the author of a PHP subtitle-polishing tool stored one options array with a `region` key and meant to pass it to whichever cloud client was active.

The two clients in Anthropic's PHP SDK name that setting differently, so one shared key fits only one of them. Amazon Bedrock's `MantleClient` takes `awsRegion:` in its constructor. Google Vertex AI's client takes `region:`, together with `projectId:`, in the `fromEnvironment()` factory, because its constructor is private.

```php
use Anthropic\Bedrock\MantleClient;
use Anthropic\Vertex;

$bedrock = new MantleClient(awsRegion: 'us-east-1');

$vertex = Vertex\Client::fromEnvironment(
    region: 'global',
    projectId: 'my-project-id',
);
```

The tool needs a separate construction branch per cloud. Each branch has its own Composer dependency as well: `aws/aws-sdk-php` for reading AWS credentials from the environment, and `google/auth` for Vertex AI.